**I discard empty responses instead of appending them to `messages`. A job result just came in. Should I start a fresh `user` message for it?**

No. With Claude's response left out, the `user` message that you sent last is still the end of `messages`, so the new async result goes into that message. The same is true if you dropped a response because `max_tokens` cut it off in the middle of a tool call.

The Claude API allows only one result per call in a message, so check what is already there. If the message has nothing for this call, add the new result, whether it is running or final. Leave the other blocks untouched. That includes the answer to a `wait` call, which stays because it says how that wait ended.